A graduate student who builds Model Context Protocol (MCP) servers for her lab follows repository activity about background jobs and pushed updates, but she sees only the written outcome. She wants to know when the people involved talk through proposals, how much time that takes, and where to find the schedule.

The meeting she is looking for is the Working Session of the MCP Tasks and Events Working Group, the group that develops Tasks (durable asynchronous execution) and defines how servers proactively notify clients of state changes. It takes place weekly and lasts 30 minutes, and its purpose is technical discussion and proposal review. Meetings are published at meet.modelcontextprotocol.io, so that is the address to check for the session's listing. The WG Leads decide meeting logistics and scheduling on their own authority.